**Q: If I drop `ant beta:worker run` for an SDK-based entrypoint, does my spawn script have to change too?**

Its variable forwarding can stay as it is. In Claude Managed Agents (beta), you swap the entrypoint when a self-hosted sandbox has to serve custom tools or use non-default memory sync settings. The new entrypoint constructs an `EnvironmentWorker` and calls `handle_item()` in Python, `handleItem()` in TypeScript, or `HandleItem()` in Go. That method picks up the same `ANTHROPIC_*` variables that your script already forwards into the container.

There is no new credential to provision for the client. The worker authenticates with the work item's secret, the per-session value that Anthropic issues and your script forwards as `ANTHROPIC_WORK_SECRET`.

```python
async with AsyncAnthropic() as client:
    worker = EnvironmentWorker(client, workdir="/workspace")
    await asyncio.create_task(worker.handle_item())
```